# Worked Example: Placing Instructions in a Claude Code Monorepo

A developer has several instructions to place in a monorepo and follows Anthropic's June 2026 guidance for Claude Code.

**Build commands and directory layout.** These go in the root CLAUDE.md, which Anthropic also recommends for monorepo structure, coding conventions and team norms. The file loads at session start, stays cached, and is re-read after Claude Code compacts the conversation. Each line costs tokens on every task.

**"All API handlers must validate input with Zod before processing."** This is a specific constraint, so it becomes a rule, a markdown file in `.claude/rules/`. Left unscoped, it would act like CLAUDE.md, loading at every session start and returning after compaction even during unrelated work. The developer scopes it with a `paths:` field:

```
---
paths:
  - "src/api/**"
  - "**/*.handler.ts"
---
All API handlers must validate input with Zod before processing.
```

The rule now loads only when Claude reads matching files, so a session that touches only documentation never carries it. Suppose handler files are scattered through several directories but not all of them. That is the case in which Anthropic favors a path-scoped rule over a nested CLAUDE.md, along with cross-cutting concerns.

**"Migrations are append-only."** Anthropic names this kind of file-specific constraint as best suited to a path-scoped rule, so it gets the same treatment.

**One team's conventions.** These go in a CLAUDE.md inside that team's directory, so each team loads only its own. Developers who never touch that team's code can skip the file with the `claudeMdExcludes` setting.